A portfolio manager knows which company is biggest today but wants a view on whose lead is hardest for rivals to erode.

Step 9, synthesis, of the competitive-analysis skill in Anthropic's anthropics/financial-services repository includes a moat assessment, which rates each competitor Strong, Moderate or Weak on four sources of advantage. Network effects are judged by the strength of the user or supplier flywheel, and by whether they are cross-side or same-side. Switching costs are judged by technical integration depth, contractual lock-in and behavioral habits. Scale economies turn on unit cost advantages at volume and minimum efficient scale. Intangible assets take in brand, proprietary data, regulatory licenses and patents. In the manager's deck, every company would receive one of the three ratings on each of the four moats.